**From memory I'd call the key `parameters` or `args`. What's the real key for a tool's inputs on the Claude API?**

The key is `input_schema`. Its value is a JSON Schema object with `"type": "object"`, a `properties` map holding one entry per parameter, and a `required` array naming the mandatory parameters. Beside `input_schema`, at the top level of the tool definition, the Claude API also needs a `name` and a `description`.

```json
{
  "name": "search_database",
  "description": "Search the product database. Call this when the user asks about a product.",
  "input_schema": {
    "type": "object",
    "properties": {
      "query": {"type": "string", "description": "Words to search for"}
    },
    "required": ["query"]
  }
}
```

Here `query` is the single parameter, and listing it in `required` makes it mandatory.